**Picking a backup deployment for refused Foundry requests**

An application on Microsoft Foundry sends requests to Claude in fast mode and retries refusals, either through the SDK middleware (client-side fallback) or in its own code. Each backup it names must be a deployment of another model, and that model's ID should lack the `-fast` marker. The reason is that Foundry offers fast mode through separate model IDs of its own.